Asset turnover, inventory turnover and receivables turnover are three turnover measures grouped as efficiency ratios, while debt-to-equity, interest coverage and debt service coverage are grouped as leverage ratios. That grouping comes from the "Financial Ratio Calculator Skill" in Anthropic's claude-cookbooks GitHub repository, a custom skill that Claude can use for investment analysis. Its name is analyzing-financial-statements, and these are two of its six categories of measures.